**Which plans and platforms offer Claude in PowerPoint**

A person on the Pro, Max, Team, or Enterprise plan who works in PowerPoint on Windows, on Mac, or on the web has access to a Claude product for building slide decks, provided that their PowerPoint version is supported. Anthropic's changelog lists that product as generally available on those four plans and three platforms, under the name Claude for PowerPoint.